**Q:** Go dev here. Which field marks a Slack channel as "Claude on" in the Claude Tag API? Half our approved channels were configured months ago with custom instructions.

**A:** The setting is `enabled`, spelled `Enabled` in the Go and C# SDKs. Set up each approved channel with it set to `true`. Your older channels are safe: a channel that is already set up keeps its other settings, so those custom instructions remain in place.

Immediately afterward, attach each Bundle (a named set of access) that the channel needs, so that Claude's first session there has its tools. The Claude Tag API is in beta and is available to Claude Enterprise organizations only.